**My manager wants evidence that maintaining our CLAUDE.md pays off. I was going to track repeated mistakes and how fast new hires ship. Is that reasonable?**

Yes, those match the two measures in Anthropic's AI-native SDLC playbook. Its leading indicator for CLAUDE.md, the shared context file Claude reads at session start, is how often Claude repeats a mistake that the file should have caught. Corrections and other changes to the file should be tracked in git history. The lagging indicator is the time a new member of the team takes to reach their first merged PR, and that figure comes from PR history.